Setup stopping with a 403 and a tunnel client logging `HTTP 403 Forbidden` can share one cause in a Claude Enterprise MCP tunnel deployment. Anthropic looks at the egress address on those two occasions, the setup run and the tunnel client's connection. If your organization has a Claude IP allowlist, check whether the address of the cluster, host, or forward proxy is absent from it.